**Should I pass one big options array to `messages->create` in PHP?**

*That's my habit with PHP libraries, so I was going to do the same for Claude.*

The Anthropic PHP SDK's call is written with named arguments: `model:`, `maxTokens:` and `messages:`. Only the message list is an array. Install the Packagist package `anthropic-ai/sdk` together with Guzzle 7:

```bash
composer require "anthropic-ai/sdk" "guzzlehttp/guzzle:^7"
```

Load Composer's autoloader first, import `Anthropic\Client` and `Anthropic\Messages\Model`, and select Claude Opus 5.6 through the `Model::CLAUDE_OPUS_5_6` constant:

```php
<?php

require 'vendor/autoload.php';

use Anthropic\Client;
use Anthropic\Messages\Model;

$client = new Client();
$message = $client->messages->create(
    model: Model::CLAUDE_OPUS_5_6,
    maxTokens: 1024,
    messages: [['role' => 'user', 'content' => 'Suggest a blog title.']],
);
print_r($message->content);
```